**How does an organization get ZDR on Claude Platform on AWS, and does anything carry over from Amazon Bedrock?**

Zero Data Retention (ZDR) is opt-in on Claude Platform on AWS. It follows the first-party Claude API policy, so you request it through your Anthropic account representative. There is nothing to bring over from Bedrock, because Anthropic's ZDR program does not apply there.

Order matters if a production workload depends on data-retention guarantees. Before migrating it, confirm two things: that ZDR is enabled for your organization, and that it applies to the models the workload uses. A ZDR arrangement might not cover every model. Covered Models, including Claude Opus 5.6, require 30-day data retention unless your organization qualifies to use them under ZDR.